**Our AWS account is opted in and the retention mode is `none`. Can I email customers today that they have zero data retention?**

Not yet. Offering zero data retention (ZDR) on Claude models through Amazon Bedrock has one more step after opting in and setting the mode. Ask your Anthropic account team to confirm that ZDR is on. Then move the traffic of your eligible end customers to that AWS account, with each customer's user profile ID in the request body. Don't tell end customers that ZDR applies before that.

Move eligible customers only. On Amazon Bedrock, ZDR applies to a whole AWS account, so end customers who aren't eligible, along with your company's own usage, belong in a different account that you haven't opted in.